**Worked Example: Researching a Purchase with Claude Web Search at Launch**

This walkthrough follows the setup that applied on March 20, 2025, the day Anthropic introduced web search, a feature that lets Claude search the internet to inform its answers. The user is a shopper choosing between products, one of the uses Anthropic highlighted in its announcement.

1. **Confirm eligibility.** On launch day, web search was a feature preview for all paid Claude users in the United States. A shopper on the free plan or in another country had to wait; Anthropic said support for both was coming soon.

2. **Turn the feature on.** The shopper opened their profile settings and toggled on web search.

3. **Start a conversation with Claude 3.7 Sonnet.** This was the model that Anthropic's getting-started instructions named.

4. **Ask for a comparison.** Anthropic said shoppers can compare product features, prices and reviews across multiple sources, so the shopper's request could cover all three. When applicable, Claude 3.7 Sonnet searched the web to inform its response.

5. **Check the citations.** According to Anthropic, whenever Claude brings information from the web into a response, it supplies direct citations so that sources are easy to fact-check. The shopper could use them to verify a price or a product feature before relying on it.

Anthropic described the goal of this kind of use as making more informed purchase decisions.